The `tools` array of a Claude API request can hold server tools, which Anthropic runs, and user-defined client tools, which your code runs, side by side. In this Python example, `web_fetch` is declared with its versioned `type`, a `name` and `max_uses`, while the custom `run_command` tool is described by `name`, `description` and `input_schema`.

```python
tools = [
    {"type": "web_fetch_20250910", "name": "web_fetch", "max_uses": 5},
    {
        "name": "run_command",
        "description": "Run a shell command on this computer and return its output.",
        "input_schema": {
            "type": "object",
            "properties": {
                "command": {"type": "string", "description": "The command to run"}
            },
            "required": ["command"],
        },
    },
]
```